**Do I upload my function to Anthropic so that Claude can run it? It converts currencies.**

With custom tools on Claude Platform, the function runs in your own code. A custom tool is one that you define, and Claude's part is limited to asking for a call. The sequence for your converter goes like this: Claude asks to call the tool, your code runs the conversion, and your code returns the result to Claude. Execution is the developer's job, so the application needs logic that handles the request and sends the result back. On the Messages API, you write that tool loop yourself.